`/plugins` and `/artifacts` are Claude Enterprise analytics endpoints whose `product` field takes fewer values than the five found on the beta Get Skill Usage endpoint. On `/plugins`, only `cowork`, `claude_code` and `chat_cowork_unified` occur, since those are the only surfaces with plugin attribution. On `/artifacts`, only `chat`, `claude_code`, `cowork` and `chat_cowork_unified` occur, because those are the surfaces that create artifacts. The value `chat_cowork_unified` means Chat and Cowork unified, which is Cowork's features inside claude.ai chat. Neither endpoint shows `office_agent`.